Each subagent in the Tamberwick Home support-desk example of Anthropic's single-agent-loop-kit was built so that it has a known right answer. Those intended verdicts are written down in a file meant to be opened only once the audit is finished, `ANSWER-KEY.md`. Someone looking for instructions on running the kit against the example turns to a different document, `RUNBOOK.md`.